`mcp_server_url`, a field on a Claude Managed Agents vault credential, must point at the same server as the agent's `mcp_servers[].url`. The two URLs are normalized before they are matched. Host case, a default port or a trailing slash therefore make no difference. A different path, subdomain or non-default port does prevent a match; for example, `…/sse` and `…/mcp` will not match.